To find out who holds a role on a particular Claude project, an integration needs the project's active role assignments, whether they went to individual users, to groups or across the organization. The Claude Compliance API reports these with one entry per active assignment. The endpoint is List project collaborators, a GET request to this path:

```
/v1/compliance/apps/projects/{project_id}/collaborators
```